**Four API changes made by a scratch port**

Four changes set the scratch-baseline port's public interface apart from Python's toml 0.10.2 encoder:

- the `_dict` parameter was removed;
- the numpy and pathlib encoders were removed;
- `TomlPreserveInlineDictEncoder` became `TomlPreserveInlineTableEncoder`;
- constructors accepted options objects.

That port is Translation B. The rulebook-guided Translation A made none of them, keeping `_dict: DictFactory` and the original class name, and supplying `TomlNumpyEncoder` and `TomlPathlibEncoder` as documented shims. The comparison appears as row 14, "API surface", in the run1-toml difference report of Anthropic's code-migration-kit-with-claude-code.